**Where do I plug in my own AWS KMS key for a workspace on Claude Platform on AWS? I don't see an encryption page in the Claude Console.**

It's a section of the Data retention page, at `platform.claude.com/data-controls/retention`. Setup on Claude Platform on AWS takes two steps, both driven by the dropdown menu at the top of that page.

First, register the key. Select **Organization** in the dropdown, which makes the **Encryption keys** section appear, and register your AWS KMS key there. Registration requires the Admin role.

Second, attach it. Switch the same dropdown to the workspace you want, then pick the registered key under **Encryption key**. If the **Encryption keys** section seems to be missing, check whether the dropdown is set to **Organization**.